# Code review: return types for beta POST calls in the Anthropic Python SDK

A pull request adds type comments to calls on four beta resources: dreams, compliance review cases, tunnels and user profiles. In the code, `client` is the SDK client and `params` is a dictionary of request parameters.

```python
a = client.beta.dreams.cancel(dream_id)                              # BetaDream
b = client.beta.compliance.review.cases.respond(case_id, **params)   # BetaComplianceReviewCase
c = client.beta.tunnels.reveal_token(tunnel_id)                      # BetaTunnel (GET)
d = client.beta.user_profiles.create_enrollment_url(user_profile_id) # BetaUserProfileActionURL
```

**Line a is correct.** `cancel(dream_id)` posts to /v1/dreams/{dream_id}/cancel and returns a `BetaDream`. The same annotation fits `archive(dream_id)` (POST /v1/dreams/{dream_id}/archive), `create(**params)` (POST /v1/dreams) and `retrieve(dream_id)` (GET /v1/dreams/{dream_id}). It does not fit `list(**params)`, where GET /v1/dreams yields a `SyncPageCursor[BetaDream]`.

**Line b is correct.** `respond(case_id, **params)` posts to /v1/compliance/review/cases/{case_id}/respond and returns a `BetaComplianceReviewCase`. So does `retrieve(case_id)`, through GET /v1/compliance/review/cases/{case_id}, while `list(**params)` sends GET /v1/compliance/review/cases and returns a `SyncPageCursor[BetaComplianceReviewCase]`.

**Line c has two errors.** `reveal_token(tunnel_id)` is a POST to /v1/tunnels/{tunnel_id}/reveal_token, and its result is a `BetaTunnelToken`. The companion method `rotate_token(tunnel_id, **params)` posts to /v1/tunnels/{tunnel_id}/rotate_token and returns a `BetaTunnelToken` too.

**Line d names the wrong URL type.** `create_enrollment_url(user_profile_id)` posts to /v1/user_profiles/{user_profile_id}/enrollment_url and returns a `BetaUserProfileEnrollmentURL`. A `BetaUserProfileActionURL` comes from a different call, `client.beta.user_profiles.action_urls.create(user_profile_id, **params)`, which posts to /v1/user_profiles/{user_profile_id}/action_urls.

The corrected lines are:

```python
c = client.beta.tunnels.reveal_token(tunnel_id)                      # BetaTunnelToken (POST)
d = client.beta.user_profiles.create_enrollment_url(user_profile_id) # BetaUserProfileEnrollmentURL
```